A data analyst turned plugin author stares at an empty line in her agent file. She knows the line should say when Claude Code ought to use the agent, but she has no idea how to start the sentence.

Anthropic's plugin-dev plugin supplies a fill-in pattern. Its agent-development skill includes the guide "Agent Triggering: Best Practices", which gives this template for the `description:` field in an agent's YAML frontmatter:

```
description: Use this agent when [conditions]. Typical triggers include [scenario 1 phrased as a prose noun phrase], [scenario 2], and [scenario 3]. See "When to invoke" in the agent body for worked scenarios.
```

She replaces `[conditions]` with the circumstances that call for the agent, writes each scenario as a noun phrase, and keeps the last sentence. The wording matters because the harness reads this field to decide when to dispatch the agent.